**Questions and answers: dynamic workflows in the Claude Agent SDK**

*Where are dynamic workflows taught?*
Recipe 08 in the `claude_agent_sdk` folder of Anthropic's Claude Cookbooks, "Orchestrate Subagents at Scale with Dynamic Workflows" (`08_Dynamic_workflows.ipynb`), shows how to trigger them from the Agent SDK.

*What happens in a dynamic workflow?*
As the recipe describes it, Claude writes a JavaScript orchestration script for the task. A runtime then executes that script in the background across a fleet of parallel subagents. The purpose is to scale beyond what one context window can coordinate.

*How do workflows differ from subagents?*
The recipe contrasts them by asking who holds the plan: the model's context or a deterministic script.

*How is a workflow started from the SDK?*
The recipe covers the `Workflow` tool, the `allowed_tools` setting and streaming the run's progress.

*What does `allowed_tools` control?*
Another recipe in the folder, "Build a Scheduled Repository Reviewer," defines it: `allowed_tools` decides which tools run without prompting, whereas `tools` decides which built-in tools exist. That recipe limits both to `Read`, `Glob` and `Grep`, which leaves its agent without a write tool.

*What appears in a generated script?*
Recipe 08 teaches how to read `agent()`, `parallel()`, `pipeline()`, phases and structured output schemas.

*How are results checked?*
The recipe uses a pattern of fan-out plus adversarial verification. Each claim gets its own verifier, the verifiers run in parallel, and a skeptic agent challenges each one before its verdict counts.